A Claude Fable 5 setup that delegates subtasks can end up bottlenecked on whichever subagent is slowest. Subagents that retain their context across subtasks avoid this, and cache reads let them cut both time and cost; these are long-lived subagents. The orchestrator that assigns the work should also exchange messages without halting for each return, which means favoring asynchronous communication over blocking.